# Where does my MCP report belong? A decision guide

Anyone who runs into trouble with the Model Context Protocol (MCP) should match the situation to a destination before posting. In the table, "specification repository" means github.com/modelcontextprotocol/modelcontextprotocol.

| What you have | Where it goes |
|---|---|
| A vulnerability | A private vulnerability report |
| A bug, typo or unclear wording in the specification or docs | An issue in the specification repository |
| A problem with an SDK or tool | An issue in the repository of that SDK or tool |
| A change to the protocol itself | A Specification Enhancement Proposal (SEP) |
| A question about how to use MCP | Not the repositories |

Several rows come with conditions.

**Usage questions.** The project asks people not to post these in its GitHub repositories. It used to take them there and stopped because of spam.

**Small fixes to the specification or docs.** If you are not a member of the `modelcontextprotocol` GitHub organization and your fix is a typo, a broken link or a small specification bug, open an issue using the "Report a bug" form and describe the fix. Nothing more is required. Any other specification or docs change is raised in the relevant working group's Discord channel or in `#general`, and a member or maintainer can take it from there.

**Inspector and the reference servers.** These accept issues only, so a problem you find in them is contributed as an issue and not as a pull request.

**Protocol changes.** A SEP cannot proceed without a sponsor, which is either a working group or the Core Maintainers. Check first whether you need one at all, since bug fixes and clarifications are exempt from the SEP process.